# How to Attach a Claude Tag Bundle to Slack

A Claude Tag Bundle groups instructions, Plugins, repositories, credentials and domains. Anthropic's beta Organization API attaches a Bundle to a Slack channel or a Slack workspace, and each such attachment is represented by a Bundle Target.

**1. Choose the scope.** Attach Bundle accepts either a channel or a whole workspace. With a workspace as the destination, the Bundle can be used in that workspace and in every channel in it. A group direct message is not a valid choice: it takes no Bundle, and the attempt returns 400.

**2. Confirm that the destination is set up.** The channel or workspace has to be set up before the call is made. Attaching never sets a channel up.

**3. Send the request.**

```
POST /v1/organizations/claude_tag/bundles/{bundle_id}/targets
```

If the Bundle is already attached to that channel or workspace, the response is the existing Bundle Target.

**4. Check the result.** List Bundle Targets uses the same path with `GET`:

```
GET /v1/organizations/claude_tag/bundles/{bundle_id}/targets
```

The response lists the Slack channels and Slack workspaces that the Bundle is attached to, ordered newest first by `created_at`. A newly created Bundle Target therefore comes before the older ones. The list covers only channels and workspaces that the organization owns. When a Bundle is attached to anything else, no Bundle Target exists for that attachment, and it does not appear in the list.